Authentication needs updating when a Claude workload moves from Amazon Bedrock to Claude Platform on AWS. API key users need a new key for the platform plus IAM permissions to use it. Request signing and IAM policies that named `bedrock-mantle`, or `bedrock` on the `bedrock-runtime` integration, change too. Alongside two STS actions, the new SigV4 service name and IAM namespace is `aws-external-anthropic`.